Learning a team's structure, tone, depth of analysis and the things it leaves out calls for a typical example of its work. For that reason, when Claude sets up Anthropic's privacy-legal plugin it requests a privacy impact assessment (PIA) that represents the team's usual output instead of a flawless one. This instruction comes from the plugin's `cold-start-interview` skill in the claude-for-legal GitHub repository.